Most features of the Zoom Video SDK are reached by traversing from the root SDK object or from a user object, but a particular share stream has no path through users. The object standing for that stream is handed to the app in a callback and, as the Zoom plugin in Anthropic's knowledge-work-plugins repository warns in its Windows guide, is "only valid within the callback context." That object is `IZoomVideoSDKShareAction`.